The coordinator of a youth football league has a BigQuery table of match results, and the league now wants to record the referee for each match as well. She would like to add that column without rebuilding the table. The endpoint reference in the bigquery-api skill of the bigquery plugin (anthropics/claude-tag-plugins) gives this as its example of a partial update in the BigQuery REST API:

```
PATCH /projects/{p}/datasets/{d}/tables/{t}
```

She sends a superset schema, meaning a `schema` whose `fields` list holds every existing column plus the new one. The new entry follows the usual field shape, for instance:

```
{"name":"referee","type":"STRING","mode":"NULLABLE"}
```

A `GET` on the same path returns the current `schema`, which gives her the existing columns to start from. `PATCH` is the partial update; `PUT` on that path is a full replace.